# Troubleshooting Claude Fable 5: Output Limits, Context Size and Refusals

**Symptom: a job needs more than 128K output tokens.**
Claude Fable 5 (`claude-fable-5`) has a max output of 128K tokens on the synchronous Messages API. A larger limit of up to 300k tokens exists in beta on the Message Batches API, through the `output-300k-2026-03-24` header. It covers Claude Opus 5.5, Claude Opus 5, Claude Sonnet 5.5, Claude Sonnet 5, Claude Haiku 5.5, Claude Opus 4.8, Claude Opus 4.7, Claude Opus 4.6 and Claude Sonnet 4.6. Claude Fable 5 is absent from that list, so choose a listed model for such output. Batching Claude Fable 5 still lowers cost: the Batch API takes 50% off its $10 input and $50 output prices per million tokens.

**Symptom: a 700,000-word corpus looks too large for a 1M-token window.**
Claude Fable 5 has a 1M-token context window, but the word capacity of 1M tokens depends on the tokenizer. On the current tokenizer, which arrived with Claude Opus 4.7, 1M tokens covers about 555k words or 2.5M Unicode characters. The figure of roughly 750k words applies to models before it. A 700,000-word corpus fits the older estimate and exceeds the current one.

**Symptom: the pipeline expects images or recent events.**
Claude Fable 5 reads text and images but writes only text. January 2026 is both its reliable knowledge cutoff and its training data cutoff, so supply later information in the prompt.

**Symptom: a request ends in a classifier refusal.**
Use the `fallbacks` parameter. It handles a classifier refusal from Claude Fable 5 by retrying the request on another Claude model.